**Q: Our company is on Claude Team right now and leadership keeps asking about "Enterprise." Who is that plan meant for, and would we lose anything by moving?**

The Claude Enterprise plan is built for organizations that need advanced security, compliance controls, and AI that scales across their teams. On features, you wouldn't lose anything, because Enterprise includes everything in the Team plan and adds security and compliance features on top. Those additions include audit logs, SCIM, custom data retention controls, the Compliance API, the Analytics API, customer-managed encryption keys, and US-only inference. Billing does change, however. Enterprise pricing works differently from Team pricing: the seat fee covers access only, and all usage is billed separately at API rates.